**Q: How is OpusClip's weekly revenue report built in Claude Code? One big prompt?**

It runs in two steps and takes about 15 minutes in total, per Anthropic's case study. In step one, a custom Zoom MCP server (a connector that links Claude Code to an outside tool), which the team built with Claude Code, automatically pulls all external call transcripts. Claude Code then spawns parallel subagents that distill each call into a structured summary. In step two, a second session gathers those summaries with data from HubSpot, Linear, and internal call transcripts, and writes an eight-section executive brief. The brief has coaching briefs per rep and sections tailored for product, marketing, and go-to-market (GTM).